Mintlify is a connector listed in the Claude marketplace on claude.com, where it carries the tagline "Search, read, and edit your documentation". Adding it connects Mintlify to Claude. According to the listing, the purpose of that connection is to let users keep their documentation accurate and up to date without leaving their conversations with Claude.